**Create External Storage: the HTTP 400 error codes**

Create External Storage, the Claude API beta endpoint `POST /v1/organizations/external_storage` (beta header `efs-2026-10-01`) that registers a bucket in an organization's own cloud account, has six error codes with HTTP status 400:

- `access_transparency_required`
- `grant_required`
- `organization_not_eligible`
- `provider_not_allowed`
- `unsupported_region`
- `user_profile_not_found`

Each one is delivered as the value of `error.details.error_code` in the response body. The endpoint may also return the general HTTP errors that apply to any method.